**What's the quickest way to get Anthropic's `ant` CLI talking to the Claude API? I just installed it and already have an API key.**

Put the key in the `ANTHROPIC_API_KEY` environment variable. That is the simplest authentication method for `ant`, the command-line tool that exposes Claude API resources as shell subcommands. No browser step or stored profile is involved:

```sh
export ANTHROPIC_API_KEY="your-api-key"
ant models list
```

An API key sits first in the order in which `ant` resolves credentials, where the first match wins. If you want to check that the key is what's being used, `ant auth status` reports which credential source won.